**Before designing our archive-tagging pipeline around Claude's Message Batches API, which hard limits should go in the spec?**

Write down one limit on size and one on retention. For size, a single batch holds at most 100,000 requests or 256 MB, so check both the request count and the byte size when you split the archive. Large requests can hit 256 MB well before the count reaches 100,000. For retention, results can be fetched for 29 days, counted from when the batch was created and not from when it finished processing. If your pipeline needs the tags after that window, have it read the results and copy them into your own storage within those 29 days.